**Webhooks in Claude Security**

Claude Security webhooks push new-finding events into your own systems in real time. A new-finding event signals that Claude has reported a new vulnerability in the code it scans. You create these webhooks in Claude Security settings. Claude Security is a capability built into Claude.ai that continuously watches codebases for vulnerabilities and suggests patches for review, and it is a beta feature available to Claude Enterprise accounts.